An external auditor reviewing a client's wallet finds tokens in the comparison that never appear in the client's ledger, several on a network the client did not mention. He asks where they come from.

The tres-asset-balance-validation skill, part of the TRES Finance plugin for Claude Code, labels these with a blue "Untracked" badge, meaning the asset is in DeBank but not tracked in TRES. According to the skill, DeBank's `all_token_list` covers all chains, so tokens held on chains that are not configured in TRES Finance appear as Untracked. Small dust amounts can also end up in this category.

For each such row, the auditor can look at the chain column and the amount to see whether an unconfigured chain or dust fits. In the HTML report, the Untracked filter button isolates these rows.